# Questions about betas, tokens and callbacks in refusal fallback

The Claude SDKs' beta refusal fallback middleware retries messages that stop with `stop_reason: "refusal"`. Besides the fallback list, its options differ by language.

**Which beta does the middleware add to my requests?**
By default it adds `fallback-credit-2026-07-01` to every request that it handles. Python, TypeScript, C#, Java and Ruby let you change this through the `betas` option.

**What happens if I pass an empty `betas` list?**
No betas are added, and refusals then arrive without a credit token, the fallback credit that the middleware would otherwise send with the retry. Go and PHP have no such switch and always send `fallback-credit-2026-07-01`.

**Can a bad token break the retry?**
No. The token goes out with `mode: "best_effort"`, which means that a failed token doesn't fail the retry.

**How do I learn why a streamed refusal reached my TypeScript code?**
Set `onError`. It's called in that situation with `kind` equal to `no_credit_token`, `chain_exhausted` or `request_failed`. The default behavior is to log the error.

**Is there a hook before each retry?**
PHP has `onFallback`, which receives the refused message, the entry and the entry's index. Nothing is set by default.

**My C# client sent the same entry twice. Why?**
On a non-streaming request, a 400 error makes C# resend the retry once without the token, provided that the retry had a token and the entry has fields other than `model`. After an error C# moves to the next entry, and it raises the last entry's error.

**Does Ruby raise in that case too?**
Ruby also moves to the next entry on a non-streaming retry error, but it hands back the refusal if the last entry fails.